Converting an ordinary Claude API message call in Java into a beta call involves more than inserting `.beta()`: the imports change too. Regular code in the Anthropic Java SDK builds its request with `com.anthropic.models.messages.MessageCreateParams`. The beta call, `client.beta().messages().create(...)`, hands back a `BetaMessage` and uses an identically named class from another package, so check this line when the class name alone looks right:

```java
import com.anthropic.models.beta.messages.MessageCreateParams;
```